**A `compaction` block with `null` content on the Claude API**

A `compaction` block whose `content` is `null` appears, with threshold compaction on the Claude API, when safeguards declined the call that writes the summary. The response's `stop_reason` is `refusal`, and no summary exists. No fallback to another model runs for a declined summary. The original messages are therefore still needed and should be kept. In Python, on the parsed JSON body:

```python
keep_original_messages = message["stop_reason"] == "refusal"
```